**I was about to paste our org's publishing token into the repo's regular Actions secrets. Is that where `MCP_GITHUB_TOKEN` goes?**

Not for an organization token. When the GitHub Personal Access Token publishes to an organization namespace on the MCP Registry (in preview), save `MCP_GITHUB_TOKEN` as an **Environment secret** on the `mcp-registry-publish` GitHub environment instead of as a plain repository secret. The publish job then declares that environment:

```yaml
jobs:
  publish:
    runs-on: ubuntu-latest
    environment: mcp-registry-publish
```

A plain repository secret is reachable by every repository writer through branch or tag pushes, and an organization registry token can overwrite any server under `io.github.<org>/*`. Configure the environment as well, restricting it to your default branch or release tags, because the `environment:` key offers no protection on its own.